**Q: I'm new to the Claude Enterprise Spend Limits API. How do I get the open requests for more budget in Python, and do I have to look up each person's spending afterward?**

Filter the increase-request list by the `pending` status:

```python
client = anthropic.Anthropic()

increase_requests = client.beta.organization.spend_limits.increase_requests.list(
    status=["pending"], limit=100
)

for increase_request in increase_requests:
    print(f"{increase_request.id}: {increase_request.status}")
```

A second lookup isn't needed. Every pending request identifies who asked through `actor.user_id` and includes a live `spend_summary`. That summary gives the requester's current effective `amount`, meaning the cap that applies to them now, and their `period_to_date_spend`. Those values are enough to make the decision. Listing requires an Enterprise Admin API key with the `read:spend_limits` scope.